**New parameters for a tool Claude is already using**

A backend release renames an argument on a tool that Claude has been calling for several turns. Rewriting the entry in `tools` can invalidate earlier thinking on models with preserved thinking and lead to a 400 error. The Claude API offers an append-only route in beta: leave `tools` as sent, add a system message at the end of the conversation, and define the tool there in a `tool_addition` block. The request must carry the beta header `inline-tools-2026-09-15`.